The head of a research lab has agreed that a postdoc should get the higher spending cap she asked for, and the lab's systems administrator wants to grant it from a script. The Claude API's beta Approve Spend Limit Increase Request endpoint does this. It approves a pending spend limit increase request:

```
POST /v1/organizations/spend_limit_increase_requests/{spend_limit_increase_request_id}/approve
```

The administrator puts the request's ID in place of `{spend_limit_increase_request_id}` and sends a `POST`. The endpoint is meant for requests that are pending, which is one of three possible statuses alongside `"approved"` and `"denied"`. A request approved through this API call has the resolution `decision`, as opposed to `auto_approval`, which marks approvals made automatically under the organization's auto-approval setting.